**What settings go into the Entra app registration that Claude Desktop on 3P signs in with for the remote Microsoft 365 connector? Do I create a client secret?**

Skip the secret. Claude Desktop signs in as a public client that uses PKCE, so none is needed. Your organization creates the app under **Entra admin center → App registrations → New registration** with these settings:

- **Name**: `Claude Desktop`, or a name you prefer
- **Supported account types**: *Accounts in this organizational directory only*
- **Redirect URI**: platform *Mobile and desktop applications*, value `http://127.0.0.1/callback`

After you select **Register**, record the **Application (client) ID** and **Directory (tenant) ID** from the overview page. You send both to Anthropic for allowlisting and enter both in the Claude Desktop configuration.